**One added argument**

Noor has a working Python script that asks Claude for placeholder descriptions for her database course. It sits silent until the full answer lands, and she wants output to appear during generation without rewriting the script.

Basic response streaming in the Claude Python SDK needs one more argument on the call she already uses. She adds `stream=True` to `messages.create` and iterates over the result. In this code, `client` is the SDK client, `model` holds the model name and `messages` is the list containing her prompt:

```python
stream = client.messages.create(
    model=model,
    max_tokens=1000,
    messages=messages,
    stream=True
)

for event in stream:
    print(event)
```

The call now delivers a series of events from a single request to Claude. The loop prints whole events. The generated text itself is in the ContentBlockDelta events.